**Windows. Every background session start fails with exit code 1, "nothing on stderr". Retrying does nothing. Fix?**

Delete `~/.claude/daemon.lock`, then open the session or dispatch it again.

This pattern in Claude Code on Windows, where `background service exited before it became reachable` repeats on every start with exit code 1 and `nothing on stderr`, comes from the lock file. `daemon.lock` names a process that Claude Code can't signal and also can't prove is gone. Every newly launched background service, the process that hosts background sessions, therefore concludes that another service holds the lock, and it exits. Removing the file is the fix when the failure repeats on every start.